# Questions from a developer using Claude Managed Agents without an SDK

**My project has no Anthropic SDK. Can it still run managed agents?**
Yes. Claude Managed Agents accepts raw HTTP requests, such as those sent by cURL, at `https://api.anthropic.com`. Raw HTTP is the approach to take when you work without an SDK or specifically need plain requests.

**What goes in the request headers?**
Four headers accompany the calls:

```
Content-Type: application/json
x-api-key: $ANTHROPIC_API_KEY
anthropic-version: 2026-10-21
anthropic-beta: managed-agents-2026-04-01
```

The last one names the Managed Agents beta, and `$ANTHROPIC_API_KEY` stands for your API key.

**Can my first call be the one that starts a session?**
No. A session runs an agent, and that agent has to exist already. Send `POST /v1/agents` first, keep the ID it returns (it looks like `agent_abc123`), and only then send `POST /v1/sessions` with that ID.

**How does the session request point at the agent?**
The `agent` field takes one of two shapes. The short one is the ID as a string:

```json
"agent": "agent_abc123"
```

The longer one is an object that also states a version:

```json
"agent": { "type": "agent", "id": "agent_abc123", "version": 1 }
```

**Where can I look at what a session did?**
Each session has a trace page. For a session whose ID is `sesn_abc123`, open:

```
https://platform.claude.com/workspaces/default/agents/sessions/sesn_abc123
```

**My API key belongs to another workspace. Does that URL still apply?**
The pattern applies, but the `default` segment refers to the Default workspace. When the key is not in the Default workspace, put your workspace ID in place of `default`.